**How `/run` and `/verify` work out the launch**

Claude Code's bundled `/run` and `/verify` skills, which launch your app to check changes, work without setup. They infer the launch from your project type (CLI, server, TUI, browser-driven) and from what is in your README, `package.json` or `Makefile`. The inference gets unreliable for projects that need anything beyond a standard launch: a database, an env file, a graphical session or a multi-step build.